**Tired of repeating the whole domain in every route key**

*My MCP tunnel proxy config has long hostnames on every `routes` line. Is there a shorthand?*

Set `tunnel_domain` to the base domain assigned to your tunnel, and the keys can shrink to bare subdomains. With a placeholder domain:

```yaml
tunnel_domain: tunnel.example.com
routes:
  wiki: http://10.0.0.12:8080
  tickets: http://10.0.0.13:8080
```

For an incoming hostname such as `tickets.tunnel.example.com`, the proxy first looks for a key equal to the full hostname. Failing that, it removes the `tunnel_domain` suffix and looks up what remains, `tickets`. If `tunnel_domain` is empty, nothing is stripped and keys must be exact full hostnames. This applies to MCP tunnels on Claude Platform, currently in research preview.